**Q: Does Jason Clinton's CISO guide deal with attackers using AI to find exploits?**

Only briefly. In "Zero risk isn't the job: a CISO's guide to agentic AI," Anthropic's Deputy CISO says AI is collapsing the time between a vulnerability existing and a working exploit. At the time of writing, Anthropic expected that in the coming months AI models would find vast numbers of bugs that had sat unnoticed in code, sometimes for years, and chain them into working exploits. Clinton says preparing for that wave should be a top priority, but Anthropic treats this external risk in a separate document, "Preparing your security program for AI-accelerated offense." The CISO guide itself focuses on internal risks.